Owen, an operations engineer at an accounting firm, has been asked to build an admin page where staff can create, view, edit and remove Zoom tracking fields. While filling in the app's permissions he looked for short scopes without a suffix and found none. The granular scopes reference in the Zoom plugin (partner-built, in anthropics/knowledge-work-plugins) lists Tracking Field endpoints with `:admin` and `:master` scopes only. These are the `:admin` forms:

```
Get      tracking_field:read:tracking_field:admin
List     tracking_field:read:list_tracking_fields:admin
Create   tracking_field:write:tracking_field:admin
Update   tracking_field:update:tracking_field:admin
Delete   tracking_field:delete:tracking_field:admin
```

Each also exists with `:master` in place of `:admin`, such as `tracking_field:write:tracking_field:master`. A page offering all five operations needs a suffixed scope for each row.